**How request routing affects features in the Claude Office add-in**

The place to which an organization's LLM gateway or cloud provider sends requests decides part of what the Claude for M365 add-ins can do. This holds for third-party platform deployments, where people use Claude in Excel, PowerPoint, Word, or Outlook without individual Claude accounts. Two features hinge on that routing: web search and code execution. If either one is missing, the destination of the organization's requests is the thing to check.